**Does axt-verify notice if an Access Transparency event changes between runs, or does it just check each event once?**

It notices changes within the run's window, which re-reads 7 days of Activity Feed events by default. `axt-verify run` checks the beta transparency log and compares previously verified events with what it recorded. Exit status `1`, a verification failure, results when such an event returns with different leaf bytes (its log entry), at another index, or without the index it formerly had.

Two related conditions also produce `1`. One is an event still pending, meaning beyond the latest published checkpoint, 24 hours after first being seen. The other is one activity `id` appearing at two indices, or twice at one index with differing content, inside a single run or a single `events FILE` input.